**Sending binary data from an MCP App to the user's device**

Binary content is encoded as standard base64 before an MCP App passes it to Claude for download. The string contains the base64 data alone, so any `data:` prefix has to be left off. It goes in the `blob` field of an item in the `contents` of `app.downloadFile`. Plain text, such as CSV rows, uses the `text` field instead.

```ts
// base64Data is a standard base64 string without a data: prefix
resource: {
  uri: "file:///chart.png",
  mimeType: "image/png",
  blob: base64Data
}
```

An error mentioning `Invalid params for ui/download-file` can point to a wrongly encoded `blob`.